An agent on Claude Fable 5.2 that keeps asking for needless approval may be obeying leftovers from earlier sessions. A memory entry such as "never retry" can stay in force long after it mattered, and notes or instruction files can hold similar rules. Deleting the stale entries from the agent's context addresses the problem. This piling up of caution appeared in Anthropic's early testing chiefly in setups with several agents working together.